**Look-alike cases: where file check coverage splits**

File checks (Inference hooks, beta for Claude Enterprise organizations) let an AI security server allow or deny certain claude.ai uploads. Coverage depends on how content arrives, so similar actions can land on opposite sides.

**Connectors.** An image that a member attaches from a connector, and that is stored as a file, is covered. A file that Claude itself fetches or sends through a connector isn't checked, or isn't always checked. The same caveat holds for text that syncs from a connected source such as Google Drive.

**Claude Code and Cowork.** As products, both are outside dependable coverage, along with cloud sessions (including a chat that continues as one), the Files API, Claude Tag and Claude in Chrome. However, a project document is covered when Claude Code or Cowork on a member's computer writes it while signed in with the member's account, just as it is when the member saves it.

**Claude's code environment.** A file such as a spreadsheet that Claude saves to a project from the environment where it runs code is covered. Project documents that Claude writes there are not included.

**Projects.** A member's attachment in a project is covered, as is one in a chat, including the unified Claude experience, Claude Desktop and the mobile apps. The new version of projects isn't checked, or isn't always checked.

**File types.** Chat and project attachments have one exception: a plain text or code file that the app reads itself.

**Outside sources.** Files that Claude moves from a linked computer, files from Slack, Microsoft Teams, Discord or email, and meeting content aren't member uploads on claude.ai, so they aren't checked, or aren't always checked.

An upload that isn't listed as covered might not be checked.